**Banner: A Windows security policy is blocking Claude's workspace**

**A Windows security policy is blocking Claude's workspace** is a banner that Claude Desktop shows on Windows when a user-rights policy prevents Claude's virtual machine from starting. It appears in third-party (3P) installs and in standard installs alike. On an affected device, tasks start, but the shell commands that Claude runs in them fail. Advanced file analysis in Chat relies on the same virtual machine and fails as well. Clicking **Copy details** on the banner copies a description of the error, which contains the code `0x80070569`.